Last week Amir, a hobbyist building a home inventory app, had a useful Claude Code conversation about his database schema. He can't recall its name or ID, and he would like to peek at candidates before reopening one.

The interactive session picker in Claude Code is built for this browsing. It opens with `/resume` inside a session, or from the shell with no arguments:

```bash
claude --resume
```

Amir moves through the list with `↑` and `↓`, or with `k` and `j`. `Space` previews the session's content, and `Ctrl+V` does too on terminals that don't capture it as paste. When he finds the right conversation, `Ctrl+R` renames the highlighted session so it is easier to spot next time, and `Enter` resumes it. `Esc` exits the picker or search mode.